`/dev/ptmx` and `/dev/pts` both belong under `read_write` in `policy.yaml`, the file that confines the NVIDIA OpenShell sandbox in the claude-quickstarts `openshell/` demo. The worker runs bash on a pseudo-terminal and needs the two paths. If they are removed, every bash call returns `bash: start bash pty: open /dev/ptmx: permission denied`, while the read, write and grep tools keep working. After restoring them, test with a new session, because file rules are fixed once a sandbox has started.